**Q: Is the default `boto3` client fine for signing the URLs that my Python MCP server gives Claude for file uploads? The bucket is called `uploads.example`, if that matters.**

Change both the client and the bucket. For uploads through the experimental `io.modelcontextprotocol/files` extension, the URL's signature should cover `Content-Length` and a write-once header such as `If-None-Match: *`. In some regions, the default `boto3` signature covers neither header. Create the client with the bucket's region and this configuration:

```python
Config(signature_version="s3v4", s3={"addressing_style": "virtual"})
```

The name matters as well. Use a bucket with no dot in its name, because a dot puts the URL on a host that all customers share. `uploads.example` has a dot, so sign URLs for a different bucket.